**Q: We already track test status in a file with our own name and schema. I assume the verify gate in cwc-long-running-agents forces us to switch to its `test-results.json` format?**

It doesn't force either the name or the format. The verify gate, `verify-gate.sh`, is a Claude Code hook in anthropics/cwc-long-running-agents that guards a results file you create in your project. The name `test-results.json` is only the default, and you can override it with `RESULTS_FILE`. The file can have any shape you like. According to the config's README, the hook only cares about two things: that the file exists, and that the agent opened evidence, such as a screenshot or console log, before touching it.